Marta teaches high school physics and uses Claude Code to build small simulation pages for her classes. One evening she types a request and gets this back:

```text
Login expired · Please run /login
```

Claude Code shows this error when it has tried to renew her saved claude.ai login and the OAuth service has rejected the stored refresh token, the credential Claude Code keeps for renewing a login. Unless another saved credential takes over, model requests stop at that point. The same problem sometimes appears as `Login expired · Sign in again to continue`.

To recover, Marta runs `/login` at the Claude Code prompt and signs in again. A `Login expired` message that ends with `or re-authenticate your Anthropic profile` is a separate error, called Anthropic profile login expired.